Only the sandbox network allowlist restricts where content can end up if text from a repository, an issue, or CI output directs Claude to move it through the developer's shell and Git. Claude Code (local mode) reads such material, and it can carry instructions of that kind. The HIPAA settings example README in the anthropics/claude-code repository raises this warning under the name "Injected instructions," among the things its example settings files leave uncovered.